Aboard a ferry, a kiosk agent checks cabin upgrades through the operator's own booking tool. The tool finishes, the satellite link blips while the answer is being posted back, and the TypeScript client crashes.

The basic streaming loop for custom tools in Claude Managed Agents stops on a failed send. The reference custom tool loop (`@anthropic-ai/sdk` 1.19.0 or later) retries instead. It begins with a client configured for more attempts:

```typescript
const sessions = client.withOptions({ maxRetries: 10 }).beta.sessions;
```

Its send helper then wraps `sessions.events.send` in a loop. On an `Anthropic.APIError` with status 408, 409, 429, 500 or above, or with no status, it waits 10 seconds and tries again. Not every failure is retried. A 401 or 403 is thrown. Other statuses below 500 mean a retry cannot change the answer, for example when the session was archived, so the event is logged and dropped.